**Q: Tools for checking Claude Code plugin hooks before shipping?**

The hook-development skill in Anthropic's plugin-dev plugin, which covers hooks (event-driven automation in Claude Code), includes three utility scripts:

```bash
# Validate hooks.json structure
./validate-hook-schema.sh hooks/hooks.json

# Test hooks before deployment
./test-hook.sh my-hook.sh test-input.json

# Lint hook scripts for best practices
./hook-linter.sh my-hook.sh
```

Each script checks something different. `validate-hook-schema.sh` takes the `hooks.json` file and validates its structure. `test-hook.sh` takes two arguments, a hook script and a JSON file of sample input, and tests the hook before deployment. `hook-linter.sh` takes a hook script and lints it for best practices. The plugin-dev README describes these utilities as production-ready.